# Design note: GitHub branch rules come before PR Steward

PR Steward, a Claude feature for GitHub repositories, writes to pull requests. It pushes commits that respond to review feedback, tries to get failing checks passing, and tries to resolve merge conflicts, starting either on its own or on request depending on the repository's setting. The branch rules below belong in GitHub before PR Steward is turned on.

**Default branch.** Add a ruleset rule that requires a pull request with at least one approval. In the same rule, require a new approval after a push, in one of two ways: dismiss stale approvals when new commits are pushed, or require approval of the most recent push.

**What counts as the approval.** The required approval does not have to come from a person. Claude's review can satisfy it under a Claude Approvals policy that lets Claude approve. An approval from a session in a self-hosted environment can satisfy it too.

**Bypass list.** The Claude GitHub App stays off the ruleset's bypass list. On GitHub Enterprise Server, the app to leave off is the one that your organization created. When PR Steward runs in a self-hosted environment, the runner's git identity stays off the list as well.

**Other branches.** The approval rule is placed on the default branch, so any other branch that should be protected from PR Steward's pushes needs rules added for it. Where a branch's history should be kept, block force pushes on that branch.